How many rewrites did a product-safety leaflet need before it passed? A toy manufacturer's dashboard answers by incrementing its own counter, and the number drifts from what the logs show.

Outcome evaluation events in Claude Managed Agents (beta, header `managed-agents-2026-04-01`) carry the count themselves. An outcome is a target result that a grader checks against a rubric, with the agent revising between checks. The events `span.outcome_evaluation_start`, `span.outcome_evaluation_ongoing` and `span.outcome_evaluation_end` each include `iteration`, a revision counter that starts at zero. The first evaluation has `iteration` `0`, the re-evaluation after the first revision has `iteration` `1`, and the sequence continues that way.

A leaflet whose end event shows `"result": "satisfied"` with `"iteration": 0` therefore passed on its first evaluation. One that shows `"iteration": 2` passed on the third evaluation, after two revisions.